# Runbook: stopping, classifying and resuming turns with the Claude Agent SDK for TypeScript

**Stopping work.** An interrupt control request aborts what a session is doing. Version 0.3.219 of the Claude Agent SDK for TypeScript added `cancel_queued` to that request, under the capability `interrupt_cancel_queued_v1`. It cancels queued and pending-dispatch messages alongside the abort. The field is opt-in, so a Stop control that should also clear waiting messages has to request it.

**Classifying a failed turn.** Two failures can be told apart by their fields.

- Overload: version 0.3.223 added `api_error_status: 529` to result messages for repeated 529 overload failures. Branch on this number, not on the wording of the message.
- Oversized conversation: when the messages alone exceed the API's 32 MB limit, version 0.3.229 made the turn end with `terminal_reason` `"api_error"`, replacing `"image_error"`. The `StopFailure` `error_details` value is `"request_body_over_limit: …"`.

**Resuming from an earlier point.** A truncating resume uses `resumeSessionAt` and discards part of the session. Version 0.3.223 added the `resumeDropsTurn` option as a guard for it. Pass it together with `resumeSessionAt` to declare the turn that the resume intends to drop. The CLI refuses the resume if anything other than that turn would be discarded. Treat a refusal as a sign that the resume would have removed more than intended, and check the chosen resume point before trying again.